One level of access, covering Claude Opus 5, 4.8, and 4.7 along with Sonnet 5, was the earlier arrangement for verified security professionals using Claude. An update on October 6, 2026 reported that three tiers had replaced it, named Defense Access, Red Team Access, and Specialized Access, and that they applied to Claude Mythos, Opus, and Sonnet models. The program that changed in this way was Anthropic's Cyber Verification Program (CVP).